**Blank Claude Desktop screen after restarting and updating**

When Claude Desktop still launches to an empty or frozen screen after a restart and an update check, two further checks remain. If your network is managed, make sure its firewall lets through the CDN hosts that the network access requirements list. If you are on Windows, look for a record of a crash: open **Windows Logs → Application** in Event Viewer and review the crash logs there.